**Q: Which models can I pick for Claude Managed Agents? I assumed it was Opus only.**

Five model families are supported. Claude Managed Agents (beta, on the Claude API and Claude Platform on AWS) works with these model IDs:

- **Claude Fable:** `claude-fable-5`, `claude-fable-5-1`, `claude-fable-5-2`
- **Claude Mythos:** `claude-mythos-5`, `claude-mythos-5-1`, `claude-mythos-5-2`, `claude-mythos-preview`
- **Claude Opus:** `claude-opus-4-5-20251101`, `claude-opus-4-6`, `claude-opus-4-7`, `claude-opus-4-8`, `claude-opus-5`, `claude-opus-5-5`, `claude-opus-5-6`
- **Claude Sonnet:** `claude-sonnet-4-6`, `claude-sonnet-5`, `claude-sonnet-5-5`, `claude-sonnet-5-6`
- **Claude Haiku:** `claude-haiku-4-5-20251001`, `claude-haiku-5-5`

Copy the IDs exactly. Two of them carry a date suffix, Claude Opus 4.5 (`20251101`) and Claude Haiku 4.5 (`20251001`), while the rest do not. Version numbers are written with hyphens, so Claude Opus 5.6 is `claude-opus-5-6`.